**Why permitting an MCP tool can change connection timing**

In the Claude Agent SDK, permitting an MCP (Model Context Protocol) tool can also affect how long the first turn waits for that tool's server to connect. If `allowedTools` or a `permissions.allow` rule in the `settings` option mentions any tool of a server, whether one tool like `mcp__github__list_issues` or the pattern `mcp__github__*`, that server becomes what is called a named server. This link to timing applies from Claude Code v2.1.284; in earlier versions the first-turn wait was the same whether or not a server was named.

```python
allowed_tools=["mcp__github__list_issues"]  # Python: github is now a named server
```